Sign-in keeps stopping for Hannah, who is testing an MCP server protected by Microsoft Entra ID's multi-tenant endpoints. The issuer that the authorization server publishes in its metadata does not match, and she is about to write her own login script to get around it.

The MCP Inspector web client has a per-server option for this case. In the server's **Server Settings**, under **OAuth Settings**, she turns on **Skip issuer metadata validation**. The option is meant only for a trusted authorization server that is known to publish a non-matching issuer, and Entra ID's multi-tenant endpoints are an example of one. A mismatch from an authorization server that she does not trust, or that is not known to behave this way, falls outside that condition, so for such a server she leaves the option off.